A privacy program manager at a fitness app has a customer asking for a copy of their data. She plans to gather everything first and send one complete letter near the deadline.

The dsar-response skill in Anthropic's claude-for-legal privacy-legal plugin rules that plan out with its "two-letter rule." Every Data Subject Access Request (DSAR) produces two letters. The first is a prompt acknowledgment, with a target of same-day to 3–5 days after receipt. The second is the substantive response, due by the statutory deadline.

The skill's reasoning is that most regimes either require or expect a prompt acknowledgment separate from the substantive response. In its words, "a single combined letter sent on day 45 is a process failure even if it is substantively correct." She should get the acknowledgment drafted now, have an attorney review it, and prepare the full response separately.